In a language-tutoring app, learners mostly chat, and the developer wants the dictionary function she supplied to run only when a word really needs checking. An earlier system prompt said "Always call a tool first before responding.", which is a strong push toward tool calls and the opposite of her aim.

On the Claude API, the system prompt can steer tool triggering in either direction. With `tool_choice` at its default of `{"type": "auto"}`, Claude Opus 5.6 (`claude-opus-5-6`) chooses on each turn between a tool call and a direct reply. To keep that triggering conservative, she replaces the old line with this one:

```text
Use your judgment about whether to call a tool or respond directly.
```

The dictionary tool remains in the `tools` parameter for requests that match its description, while conversational turns and stable knowledge are handled with direct answers.